**Tool descriptions, parameters or the agent loop?**

An agent built on Claude keeps failing eval cases, and the fix might lie in several places. Its tool descriptions, system prompt, or a skill or instruction file could need work. A different model or new values for `effort`, `thinking` or `max_tokens` might help. The agent loop or harness code could be at fault too. Which of these a round may alter, whether one, several or all of them, is agreed with the user up front. That agreement is the scope of a `/claude-api hillclimb` run.